A climbing gym chain's developer receives a Kubernetes package from a colleague's shared folder, labelled only "v3, original". He wants to know which version counts as the original of that series and what fingerprint it should carry.

The package is the Helm chart `tunnel`, part of the tunnel stack for MCP tunnels in Claude Enterprise. Release 3.0.0, released on December 15, 2026, was the first published release of Helm chart 3. The chart `tunnel` `3.0.0` had this digest:

```
sha256:0a37c8cdadc366611c92db24d0c13bb616484d036acf7454b1d275fe9d92aa17
```

That value belongs to the chart alone, because the proxy image and the tunnel client image each had a separate digest. Before deploying, the developer should complete the release verification step. Anthropic supports chart 3.0.0 and later.